**I want to trace an OCSF event back to the Compliance API activity and organization it came from. Which attributes hold those identifiers?**

Look in `metadata`. In the OCSF (Open Cybersecurity Schema Framework) 1.6.0 mapping of Security posture activities, three values are copied there unchanged: `id` to `metadata.uid`, `type` to `metadata.event_code`, and `organization_uuid` to `metadata.tenant_uid`. The `org_`-prefixed `organization_id` is stored separately, in `unmapped.organization_id`:

```json
"metadata": {
  "uid": "activity_01Kp5RvNd8Wc3TgMy6BxQf4Z",
  "event_code": "org_security_control_attestation_updated",
  "tenant_uid": "91012d09-e48b-438e-a489-1bebfd8fa6f9"
},
"unmapped": { "organization_id": "org_01JuY4bkwkH1x4PodBJaWmh2" }
```

If you validate against OCSF 1.7.0, note that `metadata.uid` identifies the OCSF event itself there and `metadata.original_event_uid` holds the source's identifier.